Writing JSON from a shell script feels like overkill to Kwame, a systems administrator who just wants Claude Code to refuse every mid-task question from one noisy MCP server.

An Elicitation hook offers a shorter route. Claude Code runs this hook when an MCP server requests user input, and the hook's matcher matches the server name. Exiting with code 2 declines the request, and the server receives the same `decline` it would get from `"action": "decline"`:

```bash
#!/bin/bash
exit 2
```

One consequence deserves attention when Kwame extends the script. On exit code 2, Claude Code ignores any `hookSpecificOutput` printed by that same hook. If the script prints an `accept` answer and then exits 2, the printed answer has no effect and the server gets `decline`. To accept or cancel through JSON, the hook must exit 0.